An "above your cost limit" entry in the options table of a measured Claude API latency search explains that a lever (a candidate latency change) was not tried because it exceeds the cost limit per task. The entry always shows the lever's price. A second element depends on where the limit came from. If the user named the limit, the price is enough. If the limit is the default and the user never named one, the entry also says that no extra cost was agreed.